Live artifacts are a feature that people can use in Claude Cowork. Cowork is Anthropic's product for collaborating with Claude on shared workspaces and long-running tasks, and support for live artifacts is one of its capabilities. Others in the same product include the built-in browser, projects for organizing tasks, and the scheduling of recurring tasks.